`--transform` and `@file` inlining are what the `ant` CLI offers for calling the API from a shell, including the Claude Managed Agents (beta) endpoints. The same CLI has a command for file-based setup:

```
ant apply
```

It syncs agents, environments and skills from version-controlled files, for example those under `agents/<agent-name>/`. The command works alongside `claude-lock.json`, where it records the agent's ID.